**Will quitting close the half-read page?**

Noor, a technical writer, had Claude Code open several reference pages in Chrome. She needs to jump back to yesterday's conversation, and before each switch she copies every URL into a note in case the tabs disappear.

She can skip the copying. With Claude Code's Chrome integration, the tabs that Claude opens are tied to the session, but exiting Claude Code or switching sessions with a command like `/resume` closes them only if they are all empty new tabs. Noor's tabs show loaded pages, so they stay open when she runs `/resume` or quits.

`/clear` behaves differently. In a local session it closes the session's tabs, open pages included, unless an agent of that session is still running on her machine. In VS Code with Claude Code v2.1.347 or later, an existing tab picked from the `@browser:` list also survives `/clear`.